Auto mode, the Claude Code permission mode in which a classifier model reviews actions in your place, runs each action through a fixed decision order and stops at the first step that matches. First, your allow, ask, and deny rules resolve immediately. Second, read-only actions and file edits in the working directory are auto-approved. Third, most other actions go to the classifier. Fourth, if the classifier blocks the action, Claude receives the reason. The first three steps all have exceptions. A write to a protected path, for example, routes to the classifier even when an allow rule matches it.